**Q: I thought the 30-day retention rule was only a Fable and Mythos thing. Does it touch any Opus model?**

It touches Claude Opus 5.6. That model has the same 30-day data retention requirement as Fable 5/5.1/5.2 and Mythos 5/5.1/5.2, and it returns the same 400 `invalid_request_error`: "In order to access this model, your organization or workspace must have data retention enabled." The exception is an organization that Anthropic has authorized to use Claude Opus 5.6 with zero data retention (ZDR). If you call the model through a cloud platform, you may have to turn 30-day retention on there. Claude Opus 5.5 has no such requirement, and neither does Claude Sonnet 5.6.